**Is Google Drive required for the Cowork prototype workflow?**

*Someone told me I have to connect Google Drive before Claude Cowork will build a clickable prototype. Our spec is just a file on my laptop, so is that true?*

That's mistaken. The Google Drive connector is optional for building a clickable prototype in Claude Cowork. When you do connect it, it has two uses: it reads the flow description, and it writes the prototype link back to the project doc. With a spec on your laptop, you can put the file in a working folder, point Cowork at that folder, and leave Drive disconnected. If you later want it, add it under Customize → Connectors in Cowork.